**A colleague fixed `required variable CMA_PG_USER is missing a value` by adding one line to `.env`. I'm seeing the same error while upgrading our self-hosted Claude Managed Agents Compose stack. Same fix?**

No. That one-line fix applies to new installs only. On a fresh install, when `docker compose up` stops with that message, you put this line in `.env`:

```text
CMA_PG_USER=cma_server
```

and then run `docker compose up --build -d` again.

Since you're upgrading a stack that already exists, leave the line out. Anthropic documents a separate upgrade fix for a missing `CMA_PG_USER`, and that is the procedure to follow in your case.